# Design note: saving a paused Claude turn for a later worker

Our report generator uses Resumable Messages on the Claude API, a beta enabled by the `resumption-2026-10-08` header. A long turn pauses with a resumption token, and a different worker may pick it up later.

## What the checkpoint stores

| Item | Note |
| --- | --- |
| The request | It is sent again on resume |
| Complete blocks | They go back in one `assistant` message |
| Latest `container` ID | Only if a response returned one |
| Last token | Replaced after each pause |
| Incomplete text | Needed if we must continue without a token |

## Scheduling

Tokens expire after 24 hours, so the queue has to reach every paused turn inside that window. The saved incomplete text is there for cases in which no token can be used.

## Request length

Our workers cannot keep one request running for 60 minutes. For that situation, the server timeout can be shortened, which makes the turn pause sooner. If the client caps the time of a whole request, that cap must be at least as long as the server timeout, so that it waits for the response.

## Limits

Nothing guarantees that a turn finishes after one or two pauses, since it can pause many times. Each job therefore carries a limit of our own, and the worker quits resuming on reaching it. The limit also contains spending, because output from earlier in the turn is counted as input on every resuming request.